**Does an interrupt without a thread ID only stop the main thread?**

*In a multiagent Managed Agents session on Amazon Bedrock, I figured a `user.interrupt` with no thread specified would hit just the primary thread. Right?*

That holds only for single-agent sessions. A `user.interrupt` event (Managed Agents beta API on Amazon Bedrock) pauses agent execution and hands control back to the user, and its reach depends on the optional `session_thread_id` field:

- Present: only the named thread is interrupted.
- Absent, multiagent session: every thread that isn't archived is interrupted.
- Absent, single-agent session: the primary thread alone is interrupted.

In your multiagent case, then, omitting the field pauses all non-archived threads. Thread IDs start with `sthr_`.